**Will Claude Desktop warn me before I run out, or does it just cut me off? (Claude for Government)**

It warns you in Claude Desktop 19.56994.0 or later. A warning appears above the message box in Chat, Cowork and Code soon after you've used 90% of your 5-hour limit or 75% of your 7-day (weekly) limit. The 5-hour warning may show up as early as 75%. Once you actually reach a limit, the app names which one and says when it resets.

Two caveats apply. During a large task you can hit a limit before any warning is shown. The warnings also track only your personal limits, so they won't alert you about your organization's credit balance or spend cap.